Users of a real-estate research tool complain that the chat window looks frozen. Server logs show the agent busily calling search and calculator tools for minutes, but almost no words reach the screen, not even an opening remark about its plan.

The tool runs on Claude Fable 5.2, and this is among the behaviors of that model that surface with no code change. Claude Fable 5.2 can work through a long series of tool calls while producing little text meant for the user. It might also issue its very first tool call without announcing what it intends to do. A quiet window therefore doesn't show that the agent has stalled. The developer should check for this when carrying prompts over, and the "Keep users informed during long turns" guidance in Prompting Claude Fable 5.2 addresses it.